Sorting incoming pull requests by hand takes up Amara's mornings, and she wants tags such as `docs` applied for her. A custom classifier in Claude Approvals (public beta for Team and Enterprise plans) can do this when `def.yml` contains `tools: [labels]`. A run can then add labels that the repository already has and remove the ones it added. The limit is 8 labels, and none may have a name that starts with `approvals:` or `claude-`.

Amara should check first whether any label gates a merge, a deploy, or a workflow, and if one does, she shouldn't grant `labels`. An added label is real, and anything that reads labels can act on it. Once a maintainer vouches for a fork's commit, the pull request's text could steer a run into adding a `safe-to-test` label that starts a workflow with her secrets.